**The `managed-settings.json` file in Claude Code**

`managed-settings.json` is the file an administrator writes to enforce an organization's policy in Claude Code, and it is the quickest way to get a policy onto each machine. It holds the keys you have decided to enforce and uses the same JSON shape as an ordinary `settings.json`. Before adding a key, look at its entry in the Claude Code settings reference, which says whether a managed source can set it.